Beekeepers send two kinds of questions to a hive-management app: quick ones about feeding dates, and hard ones about why a colony is shrinking. The C# developer, working with Claude Sonnet 5.6, wants light reasoning for the first kind and deep reasoning for the second. She tried capping the reasoning at a number of tokens, then tried switching it off, and both requests failed.

The control she needs in the Anthropic C# SDK is `OutputConfig.Effort`. On Claude Opus 5.6, Claude Sonnet 5.6 and Claude Opus 5.5, thinking is always on, and effort sets how deep it goes. Its default on these three models is `medium`, so she sets a higher level for colony problems.

Both failed attempts are rejected by design on these models: a thinking budget (`ThinkingConfigEnabled` with `BudgetTokens`) returns a 400, and so does `ThinkingConfigDisabled`. She can omit `Thinking` or send the equivalent `ThinkingConfigAdaptive`.